**`bundle_id` and `domain_id` in Update Bundle Domain**

`bundle_id` and `domain_id` are the two path parameters of Update Bundle Domain, a beta Claude Tag endpoint in the Claude API. `bundle_id` is a string that identifies the Bundle and begins with `capp_`. `domain_id` is a string that identifies the Bundle Domain, the Bundle's network rule being changed, and begins with `apr_`.

```
POST /v1/organizations/claude_tag/bundles/{bundle_id}/domains/{domain_id}
```